A mobile developer named Tomás kept a kitchen timer on his desk so he would remember to look at Claude's progress every fifteen minutes. He switches between the Claude desktop app at the office and a browser at home.

The timer is unnecessary in the desktop app. For a Claude Code project (Projects is in public beta on Pro, Max, Ultra, Team, and Enterprise plans), where Claude runs each task as a separate thread, the desktop app shows a notification by default in three cases: Claude posts in the project conversation, a thread hits an error, or a thread needs his input. No notification appears while he is viewing the project itself.

In a browser, the signal is different. Tomás checks the side panel button at the top right of the project, which shows a dot, while the Overview pane is closed, when a thread is waiting on him.